A developer connects a client built on one Model Context Protocol (MCP) SDK to a server built on another. Both libraries call themselves compliant, yet they handle a newer feature differently, and he wonders how that can happen.

SEP-2484 (created 2026-03-27) was motivated by this problem. The MCP specification is written in English, and SDK maintainers implemented from that prose. Conformance tests arrived later, if at all, and sometimes revealed that two "compliant" SDKs disagreed. No mechanism kept the conformance suite synchronized with the spec, so an SDK could be "100% compliant" under SEP-1730 (SDK Tiering) while missing major features.

The remedy ties tests to the lifecycle of SEPs, MCP's proposals. A Standards Track SEP that changes observable protocol behavior needs a merged conformance scenario before reaching `Final`, which makes the suite grow as fast as the spec does.